Searching the `com.anthropic` packages is the usual way to locate a type when writing Claude code with the Anthropic Java SDK, yet one class used with the SDK's cloud platform artifacts lives outside them. It is the Google credentials class, and its package prefix is Google's. The import to write for `GoogleCredentials` points at `com.google.auth.oauth2`.

```java
import com.google.auth.oauth2.GoogleCredentials;
```